Before the first Claude Managed Agents (beta) session can start, something has to supply its required `environment_id`. In TypeScript, that means giving the environment a `name` and describing it in a `config` object, here a cloud container with deny-by-default networking opened to package managers and MCP servers. You do not pass `managed-agents-2026-04-01`, since the SDK includes it for you. The method is `client.beta.environments.create`:

```ts
const env = await client.beta.environments.create({
  name: "my_env",
  config: {
    type: "cloud",
    networking: {
      type: "limited",
      allow_package_managers: true,
      allow_mcp_servers: true,
    },
  },
});
```